Creators waiting to join and posts waiting for a decision are among the things a brand has to look over in a Hermoso creator campaign, where creators are paid for posts. The pending posts can be seen with views, likes and comments as each platform reports them. In the Hermoso Creators & Affiliates plugin on the Claude marketplace, the skill for this review is review-campaign-posts.